`docker volume rm <volume-name>` is the step that reclaims space on a full Docker disk in self-hosted Claude Managed Agents on Docker Compose, and it deletes the volume's files permanently. Prepare by choosing the volume of a session you no longer need from `docker system df -v`; such volumes are named `<project>-ws-<session-id>`. Locate the session's container and stop it with `docker stop`, which removes it too:

```bash
docker ps --filter label=cma-server.session=<session-id>
```

Stop the container of any session that is filling the disk in the same way.